Apache limits headers at roughly 8190 bytes, within the 4–8 KB found on some servers, while others such as Cloudflare allow 128 KB. MCP traffic over Streamable HTTP is subject to whichever limits the deployment's infrastructure imposes. The numbers were cited in SEP-2243, created 2026-02-04, which mirrors JSON-RPC fields into HTTP headers and deliberately specifies no size limit, leaving the appropriate value to the service operator. That SEP documents the design as accepted; the current MCP specification supplies the authoritative requirements.